**`title`, `context` and `citations` on a `document` block**

`title`, `context` and `citations` are the three optional fields of a `document` content block that references a PDF or text file stored with the Claude Files API. They sit beside `type` and `source`, at the top level of the block. Setting `citations` to `{"enabled": true}` enables citations. The file itself is named inside `source`, where `type` is `"file"` and `file_id` is the ID from the upload response. A block for a Messages API request with all three fields:

```json
{
  "type": "document",
  "source": {
    "type": "file",
    "file_id": "file_011CNha8iCJcU1wXNR6q4V8w"
  },
  "title": "Installation Guide",
  "context": "Setup steps for the desktop app",
  "citations": { "enabled": true }
}
```